**I've got several thinking-related failures from Claude in my logs. Which ones are really the prefix mismatch problem?**

Only those saying that the block is bound to a different conversation. On Claude API models with preserved thinking, such as `claude-mythos-5-2`, that 400 error means content before a thinking block changed, and `thinking.block_binding.prefix_mismatch_behavior` (sent with the `thinking-binding-controls-2026-08-01` beta header) addresses it.

These lookalikes lack that statement, and the setting might not clear them:

- A message that stops right after "Invalid `signature` in `thinking` block".
- A message that says "cannot be modified".
- A message about `budget_tokens`.
- A message about `temperature` or a prefilled reply.

Troubleshoot those separately as thinking, extended thinking, or request field problems.